The Anthropic Computer Use Demo is a project in the `computer-use-demo` folder of the GitHub repository anthropics/claude-quickstarts. It helps developers get started with computer use on Claude, meaning Claude controlling a desktop computer through tools. The demo contains four reference implementations: build files that create a Docker container with all necessary dependencies, a computer use agent loop that reaches Claude through the Claude API, Bedrock or Vertex, the Anthropic-defined computer use tools, and a streamlit app for interacting with the agent loop.